**A 409 on update, but no path conflict**

*I didn't rename anything, yet updating a memory in my Claude Managed Agents store gave a 409. The error is `memory_precondition_failed_error`. What happened?*

The `content_sha256` precondition you sent with `memories.update` no longer matches the memory's content hash. That precondition is the optimistic concurrency check for memory stores (public beta), and it is separate from `memory_path_conflict_error`, the `409` for occupied paths. Re-read the memory, reapply your edit to the fresh text, and retry with the new hash. In Python:

```python
mem = client.beta.memory_stores.memories.retrieve(memory_id, memory_store_id=store.id)

client.beta.memory_stores.memories.update(
    mem.id,
    memory_store_id=store.id,
    content=mem.content + "\nReviewed by the docs team.",
    precondition={"type": "content_sha256", "content_sha256": mem.content_sha256},
)
```

Building the new `content` from the fresh read preserves what the other writer added.